# Design note: an internal status table for federation issuers

**Goal.** Show the platform team one table row per federation issuer in our organization, with the fields related to JWKS settings and polling.

**Data source.** The Claude API's List Federation Issuers endpoint, `GET /v1/organizations/federation_issuers`, fits the need because it returns the organization's issuers as a list. The job must authenticate with an OAuth access token that has the `org:admin` scope, since the endpoint rejects Admin API keys.

**Response handling.** The body has two fields. The job builds rows from `data`, the array of `FederationIssuer` objects, and inspects `next_page`, which is a string or null. The parser must allow for both types, because null is the value when no results remain.

**Columns.** The choices below follow the field names in the sample 200 response.

| Column group | JSON path within an issuer |
|---|---|
| JWKS object | `jwks.type`, `jwks.discovery_base`, `jwks.ca_cert_pem` |
| Top-level settings | `check_jti`, `max_jwt_lifetime_seconds`, `jwks_polling_disabled_at` |
| Poll status | `poll_status.consecutive_failures`, `poll_status.last_fetched_at`, `poll_status.next_poll_at` |

In that sample, `jwks.type` is `"discovery"`, and `ca_cert_pem` and `discovery_base` appear alongside it in the same object. The three poll values are nested under `poll_status`, while `jwks_polling_disabled_at` belongs directly to the issuer, so the mapping code should not look for it inside `jwks` or `poll_status`.

**Display.** Rows sort by `consecutive_failures` in descending order, and the two poll timestamps are shown next to it.